A garden design app has live customers logging in with Claude, and its developer is extending the same OAuth app so that people can register from its connector (a beta capability). The connector's authorization server sits at an address the app may not know yet.

The app needs a redirect URI that points to that authorization server. If one already registered does so, nothing needs adding. Otherwise, the developer opens the app's **Settings** tab in the Claude Console, adds the URI, and clicks **Save changes**.

Caution is needed because this app is live. A new redirect URI on a live app can start a review, and a review can limit sign-in to test users. The developer should check the registered URIs first and read the guidance on changing a live app before saving.